# Briefing: MaestrIA, "Keep Thinking" Prize Winner

**What it is.** MaestrIA is a web app by Benjamin Torralbo that won the "Keep Thinking" Prize at Anthropic's Built with Opus 4.7 Claude Code hackathon. It serves two groups: ordinary people get master-level home repair diagnostics, and skilled tradespeople, called maestros, get a way to demonstrate expertise.

**Who built it.** Torralbo, 20 years old and from Chiloé, Chile, had no prior programming experience. He grew up apprenticing alongside his father, Juan Rodrigo Torralbo, a certified Maestro Mayor carpenter. "My father has 30 years of craft, has restored UNESCO-listed churches, but is still invisible to the Chilean system, like hundreds of thousands of other tradespeople," he said.

**How a session runs.** The user photographs the problem, describes it in voice or text, and shares a location. Claude streams its reasoning in real time while animated bounding boxes appear over the photos. A structured diagnosis follows, covering what is broken, the material, severity from 1–5, the project budget and a time estimate. The agent then renders a map of nearby maestros filtered by trade, and a second agent drafts a WhatsApp message to send.

**Where he wants to take it.** As of June 2026, Torralbo wanted MaestrIA to expand into new builds, hardware-store integration, formal budgets, contracts, reviews and a certification system. The eventual goal is a Maestro Mayor encoded for each trade, including carpenters, architects, plumbers, electricians and masons. By his account the software can help 280,000 more maestros like his father in Chile. His prize credits go toward developing the app, digitizing his father's company as a live pilot, and his own technical growth.